Four response fields, `id`, `password`, `topic` and `join_url`, are what the backend keeps when it looks up a Zoom meeting in the REST API + Meeting SDK example (Pattern 3) of the partner-built Zoom plugin in anthropics/knowledge-work-plugins. They come from the request below, authorized with a Bearer access token held in `token`, and the function that makes the call is named `getMeetingDetails`.

```javascript
const response = await axios.get(
  `https://api.zoom.us/v2/meetings/${meetingId}`,
  { headers: { 'Authorization': `Bearer ${token}` } }
);
```